**An operator's log: one hour with an `errored` scan**

These annotated entries follow an organization-owned plugin in a `manual` marketplace, managed through the Claude Platform Plugins API. The operator chose a one-hour limit in advance.

**14:00.** The newest version has `content_scan.status` `errored` and `reason` `scan_unavailable`. (Requests sending the `ce-plugins-2026-09-01` beta see hyphens in place of underscores.) This value is ambiguous. Either this version's scan could not run, or results are unavailable, in which case every scanned version in a response shows the value, including versions whose scans are `completed`.

**14:05.** Read the version again. A changed result would be acted on, but it is the same.

**14:06.** Listed the plugin's versions. This version shows nothing new, and all other scanned versions read `scan_unavailable` too. Results might still be unavailable, so no upload. Had one scanned version shown anything else, the conclusion would be that this version's scan could not run and a new scan is needed.

**14:15 to 14:55.** Repeated the read and the list, with no change. These reads only observe, since reading a version never starts a scan.

**15:00.** Limit reached. The deciding question is whether any version of this plugin ever scanned as `pass` or `warn`. An earlier one passed, so the check is postponed until later.

Without such a history, the operator would get a new scan now. The API has no request for that, so it means uploading the same files as a new version, or using a retry in claude.ai if offered. That retry covers only the waiting version or, lacking one, the served version. With neither available, support is the next contact.